A board-game translator feeds entire campaign rulebooks to Claude Haiku 5.5 (`claude-haiku-5-5`) and wants each translation back in one piece. The longest books need more output than a normal call allows, so the developer splits them into halves and glues the results together. Nobody needs the files until the next morning.

The ceiling he keeps hitting is 128K output tokens, the limit of the synchronous Messages API. The Message Batches API allows more: there, Claude Haiku 5.5 supports up to 300k output tokens when the request carries this beta header value:

```
output-300k-2026-03-24
```

Both conditions matter. The work has to go through the Message Batches API, and the header has to be sent; the higher limit is a beta feature. Moving to batches also lowers the bill, since Batch API requests get a 50% discount on input and output.